"Restrict verified-domain connectors to your enterprise" is not a substitute for data loss prevention. The Claude Enterprise setting blocks Claude accounts outside the organization from connecting supported services with a verified-domain email address, which protects against someone accidentally attaching a work account to the wrong Claude account. It is not a control against a person who deliberately moves company data.